The `files` array on a Claude Compliance API chat message lists the files and text attachments that the user attached to that message, as claude.ai stored them. Examples are PDFs, images, spreadsheets, documents and pasted text. It isn't limited to user messages: on an assistant message, `files` can also include files that Claude gave the user from a session in the cloud. Claude Enterprise organizations get the array from the Get chat messages endpoint.